**A checklist for multi-tab drivers**

Test a custom browser driver with several tabs open. Does the state report list all of them? Is exactly one marked active? Does an action aimed at a background tab operate on that tab? The beta browser toolset in the Python and TypeScript SDKs requires a yes to each, and the API adds its own limits on the `browser_state` report. The third check covers every member (browser action) that takes a `tab_id`.